`code_execution_enabled` and `voice_mode_enabled` are update types in the `updates` array of a `ClaudeOrganizationSettingsUpdated` activity, which the Claude Compliance API returns from `GET /v1/compliance/activities`. The `code_execution_enabled` update records a change to the organization's code execution setting, which lets Claude run code and create files. The `voice_mode_enabled` update records a change to the setting that allows voice mode, meaning spoken conversations with Claude. Each carries an optional `current_value` and `previous_value` that is a boolean or null.

```json
{
  "type": "code_execution_enabled",
  "current_value": true,
  "previous_value": false
}
```